Different fields of a report often call for different lengths and styles, and a prompt to Claude can say so inside the sample output itself. Writing `<overview>A 50-word summary.</overview>` signals a target length for the overview, `<strengths>- Bullet points</strengths>` requests a list, and `<strategy>A 30-word strategic response.</strategy>` sets a shorter size for the strategy. These per-field hints are placeholder text within the example template that Claude is told to follow.